Firmware for a smart thermostat lives in one GitHub repository, and the hardware specifications live in another. The engineers want Claude, working from Slack, to change the firmware while only consulting the specifications. One of them assumes this takes two separate setups.

A single Claude Tag Bundle handles it. A Bundle gives Claude access to repositories wherever it is attached in Slack, and every Bundle holds two lists: one for write access and one for read-only access. The firmware repository belongs in the first and the specifications repository in the second. Because write access includes reading, the firmware needs no second entry for Claude to read it.

In the Claude Tag API, the lists are named `repositories` and `read_only_repositories`. The API is in beta and open to Claude Enterprise organizations only. Another Bundle that grants write access in a channel would still let Claude write to the specifications there.